**How to set up a readable recurring digest with Claude Tag**

Claude Tag lets a team tag Claude in Slack, including for a monitor or digest that posts on a schedule. Such a post lands in the channel again and again, so its shape should be settled in the request.

1. **Choose the place first.** Where you start the thread determines what Claude can reach, who else can pick the work up and which standing conventions apply.

2. **Describe the output format.** Say how long each item should be, give the status legend to use, and state what to leave out. The aim is a post that the channel can read at a glance.

   ```text
   @Claude every 6 hours, check #alerts and post one line per item: 🔴 needs a person, 🟡 watch, 🟢 fine. Skip 🟢 unless something changed.
   ```

   Here "one line per item" sets the length, the three colors are the legend, and the last sentence names what to omit.

3. **Point at a good post.** Once a post looks the way you want, you can refer to it directly: "use the format from your 9am post going forward."

4. **Set channel-wide preferences explicitly.** Claude adapts to instructions, but it won't guess that you want it to. Tell it how to behave in the channel and ask it to remember. To cut noise, for example:

   ```text
   @Claude remember for this channel: keep replies to three sentences unless someone asks for detail.
   ```

5. **Check the result.** Ask Claude what it remembers about the channel to verify which instructions stuck.